# How to specify packages for a Claude platform environment

In the Claude platform's beta Environments API, a new environment is created with `POST /v1/environments` and the configuration given in the request. Two objects deal with packages. `BetaPackagesParams` is the one used to specify which packages are available in the environment, with versions if wanted. `BetaPackages` describes the packages, and their versions, that are available in that environment.

**1. Decide whether to pin each version.** A version is optional. A package named without one installs at its latest version.

**2. Write versions the way the package manager expects.** `BetaPackagesParams` follows the version semantics of the relevant package manager. For `pip`, a pinned package looks like this:

```
package==1.0.0
```

**3. Confirm that the names and versions are real.** Validating that a package exists, and that the requested version exists, is the caller's responsibility.

**4. Check the networking mode.** Under `limited` networking, specifying packages has a precondition: `networking.allow_package_managers` must be `true`.

**5. Create the environment.** Send the configuration to `POST /v1/environments`. To list environments afterward, call `GET /v1/environments`, which supports pagination.

Steps 3 and 4 guard against different problems. Step 3 is about whether the package and version exist at all, a check that belongs to whoever writes the request. Step 4 is about the environment's own networking setting, and the requirement is stated for the `limited` mode.